**Error doesn't mention vaults, memory or credits. Still a sandbox restriction?**

The restriction messages I've seen from our Claude Managed Agents `limited` cloud sandbox were specific about the feature. Today's is vague, so I'm wondering whether it's something else.

**Answer:** It can still be one. Restricted Claude API calls with no dedicated wording get a catch-all message that depends on status. Those restricted with 400 start with `Requests sent from a sandbox with restricted network access are not allowed to use this endpoint.` Those restricted with 403 return `Access restricted by network policy. Contact IT Administrator.` If yours matches, the Claude API produced it, so adding hostnames to `allowed_hosts` has no effect. Move the call out of the sandbox rather than enabling `unrestricted` networking. This applies to Managed Agents in beta.